On Claude Code v2.1.285 through v2.1.325, a terminal or VS Code extension session normally has `auto` as its built-in starting permission mode, but it gets `default` (Manual) when two things are true. The organization has the HIPAA configuration applied, and the session is eligible for that configuration. The exception is limited to those versions, so any other version uses the normal terminal and VS Code extension default.